**Handing back an outcome that arrived minutes later**

A release bot has finished a slow test job, and Claude is paused for it. With async tools on the Claude API, the Python SDK request lists both tools and resends the full history. The last `user` message answers Claude's `wait` call and reuses the original `tool_use_id` for the final output, which needs no `status`. In the history, the pause is a `tool_use` block named `wait` with empty `input`.

```python
client = anthropic.Anthropic()

response = client.messages.create(
    model="claude-opus-5-6",
    max_tokens=1024,
    tools=[
        {
            "name": "run_tests",
            "description": "Run the test suite of one package. A run takes minutes.",
            "input_schema": {
                "type": "object",
                "properties": {"package": {"type": "string"}},
                "required": ["package"],
            },
        },
        {"type": "wait_20261101", "name": "wait"},
    ],
    messages=[
        {"role": "user", "content": "Run the tests of the api package and tell me what failed."},
        {"role": "assistant", "content": [
            {"type": "tool_use", "id": "toolu_01", "name": "run_tests", "input": {"package": "api"}},
        ]},
        {"role": "user", "content": [
            {"type": "tool_result", "tool_use_id": "toolu_01",
             "content": "Started job 12. The tests are still running.", "status": "running"},
        ]},
        {"role": "assistant", "content": [
            {"type": "text", "text": "The tests are running."},
            {"type": "tool_use", "id": "toolu_02", "name": "wait", "input": {}},
        ]},
        {"role": "user", "content": [
            {"type": "tool_result", "tool_use_id": "toolu_02", "content": "A result arrived."},
            {"type": "tool_result", "tool_use_id": "toolu_01",
             "content": "227 passed, 1 failed: test_login"},
        ]},
    ],
)
```